`null` in `programs.efs` on a customer's user profile has two readings, and the platform's own history decides between them. If the platform removed that customer's Enterprise Frontier Safeguards (EFS) eligibility mark, the empty value is expected. If it never removed the mark, it follows the "A customer has no status" troubleshooting procedure. The SDKs show the empty value in their own way: `None` in Python and Rust, `nil` in Ruby, and `Optional.empty()` in Java. C# and Go name the field `Programs.Efs`.